Sam keeps a scratch file open in the editor while asking about unrelated code, and that file keeps getting added to his messages. He would like to send only what he chooses. Claude Code 2.1.271 added a setting called Attach Open File to the VS Code extension. Turning it off stops the open file from being added to messages.

The setting leaves selections alone. Text that Sam has selected is still attached even with Attach Open File off. He can switch the setting off once, keep the scratch file open as long as he likes, and highlight a few lines whenever he wants them included in a message.